Clients of a Model Context Protocol (MCP) server on Streamable HTTP, revision 2026-07-28, declare their protocol version on each POST request to the server's MCP endpoint, not only on the first one. The requirement is a MUST. The version appears among the HTTP headers, as in this start of a request:

```http
POST /mcp HTTP/1.1
Host: example.com
Content-Type: application/json
Accept: application/json, text/event-stream
MCP-Protocol-Version: 2026-07-28
```

The last header shown, `MCP-Protocol-Version`, is the one that carries it.